With a US provider's National Provider Identifier (NPI) already in hand, a Claude user may want everything on file: practice addresses, phone numbers, enumeration status, primary specialty/taxonomy codes, state license numbers, and credentials such as MD, DO, RN or PA-C. The NPI Registry connector fetches that full record with its `npi_lookup` tool. Because providers report their own license numbers, active status still needs a check with the state licensing board.